During a demo of a theater company's budget tracker, the production manager corrects a mistyped cost code on a Cowork session and hits refresh. The tracker keeps showing the typo.

The tracker reads `tags` from the Compliance API's local session endpoints, where tags are available to eligible Claude Enterprise organizations. That object holds the tags sent with the session's latest retained Claude API call. Editing a tag therefore changes nothing in the API until the session makes its next call.

There is no event to wait for either, because the Activity Feed doesn't record tag changes on local sessions. To stay current, poll the list endpoint with overlapping `updated_at.gte` windows: set each run's bound a few minutes before the previous run's start time, then deduplicate sessions on `id`. A bound at exactly the previous time can permanently miss a session whose final call was still indexing.